CourtListener and Descrybe are the two legal research connectors of Claude for Law School Clinics, the `legal-clinic` plugin in Anthropic's claude-for-legal repository. CourtListener supplies Free Law Project's U.S. court opinions and PACER dockets. Descrybe offers three functions: primary-law search, citation lookup and quoted-language verification. The plugin's README says these connectors aren't just data sources, calling them "the difference between a verified citation and a citation you have to check."